**`window.zoomCampaignSdkConfig`**

`window.zoomCampaignSdkConfig` is the object that carries configuration and user details in the Runtime User Context Refresh example, part of the Virtual Agent web material in the partner-built Zoom plugin (anthropics/knowledge-work-plugins). It has four fields: `env`, set to 'us01', plus `apikey`, `firstName` and `email`.

```javascript
window.zoomCampaignSdkConfig = {
  env: 'us01',
  apikey: 'YOUR_API_KEY',
  firstName: 'Ada',
  email: 'ada@example.com'
};
```

'Ada' and 'ada@example.com' are sample data, and `YOUR_API_KEY` is a placeholder.